**How to start a one-page memo with Claude, in stages**

This procedure comes from lesson 20 of the Claude Academy course AI Fluency for Scientists (beta). The memo describes what will look most different about your work a year from now and how you will experiment your way there. The principle is to stay involved at every stage: first the structure, then each piece, then the whole thing.

1. **Choose a reader** for the memo.

2. **Ask for structure, not a draft.** Tell Claude who the memo is for and what it covers, then add:

```
Don't draft it. First ask me up to three questions about what I want to say, one at a time. Then propose two different structures, each as a short outline, and tell me what each one emphasizes.
```

3. **Answer the questions and pick an outline.** Speaking your answers is easier than typing them. Choose the outline that fits what you want to say, and tell Claude what you would change in it.

4. **Request a thesis statement**, which is the one point the memo has to make:

```
Propose a thesis statement for the memo, in one or two sentences. Don't draft anything else yet.
```

Say what you agree and disagree with until the thesis says what you mean.

5. **Write the first paragraph yourself**, share it in the same chat, and say:

```
Edit this for clarity.
```

6. **Write the next paragraph**, share it, and ask:

```
I want this paragraph to be the best that it can possibly be. What are three things I may not be considering that would help me get there?
```

The exercise stops here. To finish the memo, continue one paragraph at a time.